Efficiency goals direct an eval hill-climb, the iterative loop that improves a Claude-powered app against a fixed eval, at something other than quality. There are two: cut cost per request, or cut latency. Either one holds the eval's headline metric within noise of the baseline. Choosing one also places a requirement on `_state.json`, the climb's state file. Its `perf_fields` must contain `cost_usd` for a cost goal or `latency_s` for a latency goal. The goal forces that column, whether or not it was picked for display during build-eval, the earlier step that creates the eval.